**Pull request discussion: rewriting a `confirm` callback to fail closed (TypeScript)**

*Project:* a desktop agent on the beta computer toolset in the Claude TypeScript SDK. `MyDesktop` is the team's driver class, `display` is its desktop wrapper, and `askUser()` is its own function for prompting a person.

The existing callback lists the tools to ask about:

```typescript
import type { BetaComputerConfirmContext } from "@anthropic-ai/sdk/helpers/beta/toolsets";

const KEYBOARD = ["type", "key", "hold_key"];
const ASK_FIRST = new Set(KEYBOARD);

async function confirm(ctx: BetaComputerConfirmContext): Promise<boolean> {
  if (!ASK_FIRST.has(ctx.member)) {
    return true;
  }
  return askUser(`Allow the "${ctx.member}" tool?`);
}
```

**Reviewer:** Anything missing from `ASK_FIRST` is approved, so every click goes through, and so will any tool we add later. The SDK never prompts anyone itself. It runs whatever `confirm` approves, and each tool we implement is enabled by default.

**Author:** I could add a `CLICKS` array holding `left_click`, `right_click`, `middle_click`, `double_click`, `triple_click`, `left_click_drag`, `left_mouse_down`, and `left_mouse_up`, then use `new Set([...KEYBOARD, ...CLICKS])`.

**Reviewer:** That covers clicks, but an unlisted tool still passes. Invert the test. Approve the four tools that have no effect on the desktop and ask about the rest:

```typescript
const NO_EFFECT = new Set(["screenshot", "zoom", "cursor_position", "wait"]);

async function confirm(ctx: BetaComputerConfirmContext): Promise<boolean> {
  if (NO_EFFECT.has(ctx.member)) {
    return true;
  }
  return askUser(`Allow the "${ctx.member}" tool?`);
}

const desktop = new MyDesktop(display, { confirm });
```

**Author:** Done. `ctx.member` gives the tool's name, and `ctx.input` holds the call's input, which I'll show in the prompt next. Could we drop `confirm` in test runs?

**Reviewer:** With no `confirm`, the SDK runs all calls, clicks included. Our driver also implements `type`, so the constructor would raise a configuration error unless `configs` disabled the keyboard tools.